Skills compose. In Claude's Agent Skills feature, where each Skill is a package of instructions, metadata and optional resources, several Skills can be combined to carry out a complex task with multiple steps. Skills also specialize: they tailor Claude's capabilities to tasks in a particular domain by supplying workflows, context and best practices. The effect is that a general-purpose agent becomes a specialist.